A release manager named Tomasz is reviewing the automation in anthropics/claude-agent-sdk-python. Before anyone has Claude write up the notes for a new version, he wants to know which actions that job is permitted to take in the repository.

His answer sits in the frontmatter, the settings block at the top of the `generate-changelog` command in `.claude/commands/generate-changelog.md`:

```
allowed-tools: Edit, Bash(git add:*), Bash(git commit:*)
```

The line names three things. `Edit` covers changes to files, `Bash(git add:*)` covers `git add` shell commands, and `Bash(git commit:*)` covers `git commit` shell commands. No other tool or shell command appears in the list. The three entries match the command's work, which is to update CHANGELOG.md and then commit the changes.